Finding out which languages live transcription offers takes a short loop in the partner-built Zoom plugin's C++ example for the Windows Video SDK, published in anthropics/knowledge-work-plugins. For every language object `lang`, one line is written to `std::wcout` with the language's ID followed by its name:

```cpp
std::wcout << lang->getLTTLanguageID() << L": " 
           << lang->getLTTLanguageName() << std::endl;
```

The collection being looped over is the return value of `GetAvailableLanguages()`, a method of the example's `TranscriptionManager` class.